A chemistry teacher planning a lab wants her script, the students' instructions and one shared data table to stay matched across her copy and theirs. The `k12-lesson-plan-creation` skill from Anthropic's anthropics/k12-teacher-skills repository handles this in `lesson.json`, the JSON file of lesson content. Each investigation or explanation task in a science lesson is stored under its own numbered key, `shared.t1` through `shared.tN`, in this shape:

```
{teacher: <facilitation script>, student: <the task as students read it>, stimulus?: [data table or diagram blocks both pages show]}
```

The `teacher` field holds the facilitation script, and the `student` field gives the task as students read it. The question mark marks `stimulus` as optional. It is a list of data-table or diagram blocks that appear on both the teacher page and the student page, which is where her table belongs.